**The `completion/complete` request in MCP**

`completion/complete` is the method a Model Context Protocol (MCP) client calls to get autocompletion suggestions from a server. Its params include `ref`, which specifies what is being completed, and `argument`, an object holding the argument's `name` and current `value`. This request asks for suggestions for the `language` argument of the `code_review` prompt:

```json
{
  "jsonrpc": "2.0",
  "id": 1,
  "method": "completion/complete",
  "params": {
    "ref": {
      "type": "ref/prompt",
      "name": "code_review"
    },
    "argument": {
      "name": "language",
      "value": "py"
    }
  }
}
```

The example omits the `_meta` fields for brevity. Under the 2026-07-28 specification, a real request MUST include them.